**A feature to rule out when HIPAA eligibility is mandatory**

Applications bound to be HIPAA eligible need to check the data handling status of the Claude Platform features they depend on. One feature that fails this check is the one that connects a workspace to Model Context Protocol (MCP) servers inside an organization's own network: MCP tunnels, with the endpoint `/v1/tunnels`. Its HIPAA status is "Not eligible," so such an application gets no HIPAA eligibility from it. The feature is in research preview on the Claude API.